**Planning sheet: checking coding-club submissions in many languages**

An instructor lets students solve the weekly puzzle in any language and wants an agent to build and run each entry. She uses Claude Managed Agents (beta) with a `cloud` environment, where the agent's sandbox is a Linux container on Anthropic-managed infrastructure. Her rules for students come from what that sandbox contains.

| Language | Version to target | Build or package tools |
| --- | --- | --- |
| Java | OpenJDK 21 | Maven, Gradle |
| PHP | 8.3 | Composer |
| Go | 1.27 | Go modules |
| Rust | Stable toolchain (rustup) | Cargo |
| C and C++ | GCC 13 or Clang | make, CMake, Ninja |
| Ruby | 3.3 by default; 3.1 and 3.2 also installed | Bundler, RubyGems |
| Python | 3.11 by default | pip, uv, Poetry |

**Rule on Ruby versions.** A student who wrote for 3.1 or 3.2 must say so. The `ruby` command runs 3.3 until the agent sources the matching `use-ruby-*` script from `PATH`, and that switch affects the current shell.

**Rule on resources.** The sandbox has up to 8 GB of memory and up to 10 GB of disk. A brute-force entry that needs a 12 GB table in memory is over the limit, and thirty sets of build output share the same disk allowance.

**Rule on dependencies.** Network access is chosen per environment and is either `unrestricted` or `limited`. The instructor will read what each mode permits before she lets students declare packages that must be downloaded.

These versions and limits hold for cloud sandboxes. A self-hosted sandbox would offer whatever her own worker provides.